An operations lead at a gym franchise wants a chatbot to draw on membership policies, but half of the documents are still being revised. He asks whether everything must be finished and uploaded before the searchable collection is built.

For the Claude Customer Support Agent quickstart in Anthropic's anthropics/claude-quickstarts repository, the collection is an Amazon Bedrock knowledge base, and the README's example uses the Amazon S3 storage service as its source. When S3 is the source, a bucket must be created first as the place to upload files. The files themselves need not all be there yet, since the README notes they can also be uploaded after the knowledge base is created. When he chooses a location for the knowledge base, it can be S3 buckets, folders or even single documents, so he could point it at one folder of policies.